When an organization wants a particular directory connector blocked, Anthropic's beta organization API represents that as a Connector Request Block. One block covers one directory connector, so the connector's own ID, `directory_connector_id`, is what identifies the block in requests. These blocks live under the base path `/v1/organizations/connector_request_blocks`, and a specific one is reached by appending the ID:

```
/v1/organizations/connector_request_blocks/{directory_connector_id}
```